Covering for a colleague on leave, a materials coordinator inherits a half-finished round of supplier pricing. He wants to know where Claude looks up the plant's standard clauses, the shops it may ask, the progress so far and the replies.

The `supplier-quote-request` skill in Claude for Manufacturing takes each from a stated place:

| Input | Where it comes from |
|---|---|
| Standard quality clauses and terms | `## Plant context`, captured during the `onboarding` skill |
| Approved suppliers by commodity | `### Approved suppliers` in `## Plant context` |
| Sourcing event state | the `## Sourcing events` block on the Open work page, or a table the buyer pastes |
| Returned bids | supplier emails (Microsoft 365, read-only), PDFs, spreadsheets or pasted text |

To pick up his colleague's round, the `## Sourcing events` block is the place that holds its state. Bids that he has only as text can be pasted in.